**Code review: a Python cache warm-up for `claude-opus-5-6` on the Claude Messages API**

The pull request adds a pre-warm call, which is a request meant only to load the system prompt into the prompt cache before users arrive.

```python
client.messages.create(
    model="claude-opus-5-6",
    max_tokens=0,
    system="You are an expert software engineer with deep knowledge of distributed systems...",
    messages=[{"role": "user", "content": "warmup"}],
)
```

**Comment 1: the breakpoint is missing.** No `cache_control` marker appears anywhere in this request. Define the system prompt once as a list of blocks with the marker, and share that object between the warm-up and real requests:

```python
import anthropic

client = anthropic.Anthropic()

SYSTEM_PROMPT = [
    {
        "type": "text",
        "text": "You are an expert software engineer with deep knowledge of distributed systems...",
        "cache_control": {"type": "ephemeral"},
    }
]

client.messages.create(
    model="claude-opus-5-6",
    max_tokens=0,
    system=SYSTEM_PROMPT,
    messages=[{"role": "user", "content": "warmup"}],
)

response = client.messages.create(
    model="claude-opus-5-6",
    max_tokens=1024,
    system=SYSTEM_PROMPT,
    messages=[{"role": "user", "content": "How do I implement a binary search tree?"}],
)
print(response.usage.model_dump_json())
```

Only the token budget and the user message differ between the two calls.

**Comment 2: verify the hit.** For a request that reuses the cached system message within the cache lifetime, expect `cache_read_input_tokens` to equal the whole system message, `cache_creation_input_tokens` to be 0, and `input_tokens` to count just the user's message.

**Comment 3: keep it out of batches.** The description proposes moving the warm-up into a Message Batches job. That will fail, since `max_tokens: 0` is rejected inside a batch request. Time-to-first-token, the thing pre-warming improves, does not apply to batch processing, and an entry written there would likely be expired by the time the follow-up request runs.